The code-map template (`code-map.md`) belongs to the playground skill in Anthropic's Playground plugin, kept in the GitHub repository anthropics/claude-plugins-official. It guides the building of code maps, which are self-contained interactive HTML pages that draw a codebase's architecture as nodes and connections on an SVG canvas. The template defines a layer color palette for a light theme. That palette assigns one node fill color to each of six architecture layers: Client/UI, Server/API, SDK/Core, Agent/Logic, Data and External.